The `/matter-intake` skill in the litigation-legal plugin of Anthropic's claude-for-legal repository does not run the conflicts check itself. What it does is record the result, the status, the method and the entities checked. Actual clearance happens in whatever system, or judgment, the house practice profile declares. When a user says "cleared," the skill accepts that at face value and captures the metadata.